**A 400 `invalid_request_error` caused by retention settings**

On the Claude API, a Claude Fable 5.2 request fails with a 400 `invalid_request_error` when it comes from an organization or workspace without 30-day data retention. Teams leaving Claude Opus 5 can run into this if they have an arrangement called Legacy ZDR, short for legacy zero data retention, which Claude Opus 5 is available under. For those organizations, one task comes first in the migration: either turn on 30-day retention for the workspace or ask the Anthropic account team to confirm eligibility.